**Decision guide: `cost-optimize`, `prompt-audit` or `latency-optimize`**

The `/claude-api` command offers three related workflows for tuning a project that calls the Claude API. Pick by what is hurting.

| Your concern | Workflow |
|---|---|
| Overall spend | `cost-optimize` |
| Only the prompts, skills and tool descriptions | `prompt-audit` |
| Response time | `latency-optimize` |

**Choose `/claude-api cost-optimize` when the bill is the problem.** It is the holistic cost pass, examining request shape, caching, loop structure, output, batching, effort and model. The workflow opens by establishing scope, a quality bar and a baseline, and it closes with two deliverables: the cost profile and the changes.

**Choose `prompt-audit` when the question is limited to the prompt surface.** That surface means prompts, skills and tool descriptions, and the audit looks at nothing beyond it. The cost workflow includes the same audit as one sub-lever of input hygiene, so a full cost pass already covers it.

**Choose `latency-optimize` when speed is the constraint rather than spend.** It is the sibling of the cost workflow.

**When both money and speed matter,** be aware that the goals can conflict. Several cost levers make responses slower. Batch processing does so above all, and re-running failed tasks at higher effort adds delay too. In that situation, report seconds beside dollars so that a saving is never accepted without seeing its effect on response time.